When paging through local sessions or their messages fails on an undecodable token, several causes are worth checking in the Claude Platform Compliance API. Was the token shortened or changed in storage? Did another endpoint issue it, or was it issued under another parent organization? On the messages endpoint only, was it issued for a different session or a different `order`? Each of these produces the same result on the two paginated local session endpoints: HTTP 400, type `invalid_request_error`, message `The page parameter is not a valid cursor for this request.`